An attorney who keeps several engagements in separate folders starts reviewing a dismissal and wonders which set of notes will be used and where the draft will land.

The termination-review skill in the employment-legal plugin (Anthropic's anthropics/claude-for-legal repository) has Claude check `## Matter workspaces` in the practice-level CLAUDE.md. For in-house users, `Enabled` defaults to `✗`, and the skill simply uses practice-level context.

If workspaces are enabled and no matter is active, Claude is to ask which matter applies. The attorney either says `practice-level` or runs:

```
/employment-legal:matter-workspace switch <slug>
```

Claude is then told to load that matter's `matter.md` for context and overrides, and to write outputs to `~/.claude/plugins/config/claude-for-legal/employment-legal/matters/<matter-slug>/`. It must never read another matter's files unless `Cross-matter context` is `on`.